Before wiring up any interface, a freelance developer named Fatima wants to see exactly what text her new server template will put in front of Claude. Her current method is scattering print statements through the Python code.

The MCP Inspector gives her that view. It can test prompts, the pre-built instructions that an MCP server returns as messages. Fatima navigates to the Prompts section, selects her prompt, and provides any required parameters. The Inspector then displays the generated messages that would be sent to Claude. For a prompt named "format" that takes a `doc_id`, entering outlook.pdf produces a Get Prompt result containing one message with the role "user". She can read that output directly and remove the print statements.